**Q: Capacity planning question. If I send 100,000 tokens with `inference_geo: "us"` under a Priority Tier commitment on the Claude API, how much of my committed capacity is used?**

**A:** The US-only multiplier turns those 100,000 tokens into 110,000. With a Priority Tier commitment, each token consumed with `inference_geo: "us"` draws down 1.1 tokens from your committed TPM (tokens per minute). The 1.1x factor for US-only inference, available on Claude 4.6 and later models, affects how tokens are counted against capacity as well as what they cost.

This is consistent with how other pricing multipliers, such as prompt caching, affect burndown rates, meaning the pace at which usage consumes committed capacity.